Reading a million tokens from the cache costs $0.20 on Claude Opus 5.6, which is 5% of that model's $4 base input price. Writing them to the cache is priced above base input, and the amount depends on duration: $8 per million tokens for the 1-hour write and $5 for the 5-minute write. These are the prompt caching rates for `claude-opus-5-6`.